**`BrowserFindInput` fields in the Claude Messages API**

`BrowserFindInput` is the input object for the `find` action of the browser toolset in the Claude Messages API, the action that locates page elements from a description. It has two fields. The `query` field is a required string holding a natural-language description of the element or elements to find. The `tab_id` field is optional and accepts a string or null.

```
BrowserFindInput object
  query: string
  tab_id: optional string or null
```